At a logistics company, the billing, tracking, and claims teams each want their own piece of the new customer assistant. The head of the platform group notices that the system diagram looks like the staff directory.

Anthropic describes this pattern in its October 22, 2026 article "Building agents: When to fold subagents into your main agent loop." It says enterprises too often give each team or problem type its own subagent (an agent with separate context window, tools, and instructions), so the architecture becomes a copy of the org chart, which it calls "Conway’s law at work." Typically each capability is owned by a separate team, each team builds its own agent, and a central platform team builds an orchestrator on top. The structures include orchestrator-subagent and a single agent with specific agents exposed as MCP tools. Anthropic says this looks like the simplest solution but introduces immediate complexity.